A code-review bot lets each repository pick its model from a dropdown, and its maintainer wants a "quicker replies" checkbox beside it. The bot calls the Messages API on Claude Models on Google Cloud (Anthropic managed). Which dropdown entries should enable the checkbox?

The checkbox maps to fast mode, set with `speed: "fast"`, and support on this platform depends on the model. Claude Fable 5.2 and Claude Mythos 5.2 have fast mode in Messages API requests, as does Claude Opus 5.5, so those entries qualify.

Claude Opus 5 doesn't qualify: its fast mode exists only on the Claude API (Messages and Managed Agents). Claude Opus 4.6 must never receive the field here, since `speed: "fast"` on that model returns a 400. Fast mode on any other model is unconfirmed on this platform, so the maintainer tests it before enabling the checkbox.